The waiting period for approval of a change to a live Linked billing app (Claude Platform OAuth, beta) has three rules. Customers who linked earlier remain linked, and requests that you bill to them continue to work. A customer who unlinks can link again only through a person on the app's **Test users** list. A change to a spend cap follows the cap rules that apply while testing. The period begins when you change the name, logo, homepage, or redirect URIs, and organizations with invoiced billing don't enter it.